Identical wording in close-out notes for machines of different makes is read as a default entry that a technician clicked, which is no observation about the machine now down. A note like that cannot support any candidate cause for the failed machine. It is not hidden, though: it carries the label "same text on N assets — not specific to this machine" and can be raised as a pattern across the fleet. This rule is one outcome of the template check in breakdown-diagnosis, a skill in Anthropic's Claude for Manufacturing plugin.